Claude Tag can sift through everything that a team gives it access to. That range includes chat history, shared documents, and even the team's connectors and tools. The product places Claude in a channel of a team workspace like Slack and is available for Team and Enterprise accounts, with the organization controlling how much access Claude has to sensitive data and tools.